Two scripts can share a single matcher when both are placed in the same `hooks` array. The plugin-structure skill's advanced example in Anthropic's claude-plugins-official repository does this for a configuration check and a team notification, each keeping its own timeout of 45 and 30 respectively. Both sit under `"matcher": ".*"` in the `Stop` entry of the `enterprise-devops` plugin's `hooks/hooks.json`:

```json
"hooks": [
  {
    "type": "command",
    "command": "bash ${CLAUDE_PLUGIN_ROOT}/hooks/scripts/quality/check-config.sh",
    "timeout": 45
  },
  {
    "type": "command",
    "command": "bash ${CLAUDE_PLUGIN_ROOT}/hooks/scripts/workflow/notify-team.sh",
    "timeout": 30
  }
]
```